Three kinds of files come out of one of Anthropic's creative skills for Claude: a philosophy in .md form, an interactive viewer in .html form and generative algorithms in .js form. They arrive in a set order. The philosophy is step one, and the p5.js generative art that expresses it, made of the .html and .js files, is step two. The skill that prescribes this sequence is algorithmic-art, found in the anthropics/skills GitHub repository.